A system instruction added partway through a Claude API conversation has two type names in the Anthropic C# SDK, depending on the path in use. Outside beta, it is written as `new SystemMessageParam { Content = "From now on, include type annotations." }` and added to `Messages`. For requests on the beta path, the type to reach for is `BetaSystemMessageParam`.